**Q: I added `description` and `priority` to the frontmatter of a file in `.claude/rules/`. Claude Code didn't complain, so I assume they're doing something?**

They aren't. `paths` is the only frontmatter field Claude Code reads from a rule, and it ignores any other field without raising an error, so the silence tells you nothing. Claude won't see those values as part of the loaded rule either, because Claude Code removes the frontmatter before putting the rule into context.

The `paths` field itself is optional. It holds glob patterns that scope the rule to matching files, and you can write it as a YAML list or as a comma-separated string. Here is the list form:

```markdown
---
paths:
  - "lib/**/*.ts"
  - "tests/**/*.test.ts"
---
```